Oversized or vanished inputs produce distinct errors for a dream, the research-preview Claude Managed Agents job that rebuilds a memory store from session transcripts. A session deleted after the dream's creation is reported as `input_session_unavailable`. When the input store gets deleted or archived once the dream exists, the error reads `input_memory_store_unavailable`. A store bigger than the pipeline's size limit yields `input_memory_store_too_large`. Each of these strings appears in the dream's `error.type`.